A Compliance API delete call, which is permanent, is one of three things that can remove the content behind an ID in the Claude Compliance API. A retention policy is the second. The third applies to files and artifacts: a user might have deleted the chat in claude.ai. Given these routes, a 404 on an ID that was known before usually means the content is gone, although some 404s have other meanings.